When a Zoom Contact Center agent switches from one engagement to another, the notes they write should follow that switch. The approach is to key stored notes by `engagementId`. Before storing anything, the app configures the Zoom Apps SDK with engagement capabilities through `config`, then loads both `getEngagementContext` and `getEngagementStatus`. This setup begins the agent notes app scenario in the contact-center skill of the partner-built Zoom plugin, found in Anthropic's knowledge-work-plugins GitHub repository.